**From a pending pull request to a merge**

Depending on where a pull request stands, the next move might be requesting an approval from a person with write access, fixing Code Review's findings, or simply waiting for a review to end. The check's title tells you which, and it is worth rereading after each action. A passing check lets you merge under the repository's own GitHub rules, and an approving review from Claude is possible only where the policy permits one. This read, act, reread and merge cycle is how you pass the **Claude Approvals** check.